A museum's web developer, Tomás, is writing a script that prints the system-level instructions added to every session of the museum's exhibit-research agent. He wonders whether the script must also handle pictures or PDFs in those instructions.

It does not. He reads the agent's deployment (a configured instance of an agent) through the `anthropic_beta_deployment` data source of the Anthropic Terraform provider, which is in public beta. There, `initial_events` lists the events sent to each session immediately after creation, and `initial_events.system_message.content` is a list of system content blocks to append. That list is text-only. The single block attribute is `text`, and the string inside it, also named `text`, holds the text content. The full path is:

```
initial_events.system_message.content.text.text
```

Tomás's script only has to walk the `content` list and collect that string from each block.